**Joining a Zoom meeting from an Android app**

Anthropic's `knowledge-work-plugins` repository on GitHub includes a partner-built Zoom plugin, a Claude plugin for planning, building and debugging Zoom integrations. Among the examples in its Meeting SDK skill is a short document titled "Android Join/Start Pattern", stored at `partner-built/zoom-plugin/skills/meeting-sdk/android/examples/join-start-pattern.md`. It describes how an Android app joins a meeting as an attendee, how it starts one as a host, and which guardrails apply.

The attendee path divides the work between a backend server and the app. The backend acts first and creates an SDK signature, also described as a JWT, that is short-lived. The app then initializes the Meeting SDK, and it does not assume that initialization worked: it checks that the init callback reported success. After that check the app executes the join, supplying a normalized meeting number together with the passcode.

The fourth item in the attendee list concerns timing. Meeting status callbacks are the notifications through which the SDK reports the state of the meeting, and the app is expected to subscribe to them before the join call returns. Although the item is listed after the join step, its deadline falls no later than the end of that call.

One guardrail bears directly on the first step. The pattern states, "Do not hardcode secret in app." This fits the division of labor in the join flow, where the signature comes from the backend and the Android app is not the component that creates it.